**How to trace changes to sharing settings with the Claude Compliance API**

An administrator who wants a history of the organization's project, chat and artifact sharing settings can build one from the activity feed.

1. Call `GET /v1/compliance/activities` and keep paging until `has_more` is `false`. A page can hold fewer than `limit` activities while more remain.
2. In the response's `data` array, find the `ClaudeOrganizationSettingsUpdated` activities and read each one's `updates` array, which holds the setting-change entries.
3. Keep the entries whose `type` is one of the three below.
4. Compare `previous_value` with `current_value`. Both fields are optional, and each holds a boolean or null.

The three types cover different kinds of sharing:

- `claude_ai_project_sharing_enabled` (object `ClaudeAIProjectSharingEnabled`) is the Claude.ai project sharing setting. It controls whether members can share projects with new recipients, meaning people, groups, or the whole organization.
- `claude_ai_chat_org_sharing_enabled` (object `ClaudeAIChatOrgSharingEnabled`) is the Claude.ai setting that lets members share a chat with everyone in the organization.
- `artifact_parent_organization_invites_enabled` is the setting that allows email invitations to an artifact for people in other organizations under the same parent organization.

This Python filter performs step 3 on a parsed activity:

```python
SHARING_TYPES = {
    "claude_ai_project_sharing_enabled",
    "claude_ai_chat_org_sharing_enabled",
    "artifact_parent_organization_invites_enabled",
}

def sharing_changes(activity):
    return [u for u in activity["updates"] if u.get("type") in SHARING_TYPES]
```

The code uses `.get("type")` because `type` is optional on these entries. For the artifact invitation entry, a null `previous_value` means the organization had not set the setting, so it was off. A change from null to `true` therefore shows those invitations going from off to on.